Does an exception from a Claude API SDK always report the first failed attempt? It may not, because the SDK can have tried the request again before passing the error on. What a handler receives is an error left after the SDK's own retries, where any took place, have failed. An error sent inside an already started stream is one case with no retry: the SDK passes that error event on without repeating the request.